An IT administrator at a logistics company has heard that Claude can answer typed questions about how the staff use it, and she wants to know whether the feature is released and whether her company's plan covers it. The feature is Analytics Chat, and Anthropic announced in the Claude changelog that it became generally available on the Claude Enterprise plan. The entry is filed under the Claude product, for the IT and admins department, with Enterprise as the account type. Her company is on Enterprise, so the announcement applies to it. Analytics Chat takes plain-language questions about an organization's usage of Claude and returns a chart, table or stat card. She can look for it on the Analytics page in Claude, where it is on by default.